A mid-level attorney reviewing a vendor's hosting agreement sees a liability cap higher than her team normally accepts, and she wants the review tool to know that such calls belong to someone above her. Anthropic's claude-for-legal repository includes the commercial-legal plugin, whose cold-start-interview skill asks about this under approval levels when the user has no escalation matrix to share. Claude asks who signs off in three cases: a term above playbook, meaning beyond the team's standard positions, such as a higher limitation-of-liability cap or an indemnity structure outside the fallbacks; a risk that needs a second opinion; or a decision above the user's authority. She may answer with a name, a role such as the GC, her boss or the deal partner, or "I decide myself." The plugin uses this to tell "you can handle this" from "loop in [X]."